**Our event source can be silent for days. Won't the cursor my MCP client saved go stale and get reported as a gap even though nothing happened?**

The MCP Events extension (SEP-3415, created 2026-10-05, Final) prevents that by advancing the cursor, the client's opaque resume position, during quiet periods. Each delivery mode has a carrier: in push mode the heartbeat includes the cursor, in webhook mode the refresh response includes it, and poll returns it even on empty results. Without this, a long silence would leave the client holding a cursor older than the upstream's retention window, producing a spurious `truncated: true`, the flag that means events were skipped. These periodic messages already exist, so no new traffic is added.